Claude Mythos 5.2 and Claude Mythos 5.1 support mid-conversation system messages on Amazon Bedrock (bedrock-runtime), Claude Models on Google Cloud (Google managed) and Microsoft Foundry (hosted on Anthropic). The feature means appending a `role: "system"` message to `messages` in the Messages API so an instruction applies from that point onward. On bedrock-runtime, requests must go through InvokeModel, since Converse is excluded. Claude Platform on AWS and Microsoft Foundry (hosted on Azure) leave both Mythos versions off their lists for this feature.